# Decision Guide: Which Claude API Cost Levers Can Be Applied Now?

Cost levers for the Claude API come in two kinds. *Free wins*, such as prompt caching and batch processing, lower the bill without lowering output quality. *Tradeoffs*, meaning budgets, effort, model choice and multi-model architectures, exchange cost for intelligence. What may be done with each depends on the checks the project has.

| Check available for the code path | Free wins | Tradeoffs |
|---|---|---|
| An eval covering this traffic class | Safe to propose | The eval can validate them |
| An eval covering only another traffic class | Safe to propose | Needs an eval before applying |
| Only the owner's manual review | Review gates them | Never cleared by review |
| Nothing | Safe to propose | Needs an eval before applying |

A traffic class is a distinct workload, for example an interactive path or a nightly job. An eval validates only the class it covers, which is why the second row is treated like the fourth.

Having no eval is not a reason to halt the audit. Propose the free wins, label every tradeoff "needs an eval before applying", and ask the owner what outcome check they can supply.

One more filter applies before ranking anything: the platform. Code may target the first-party Anthropic API, Claude Platform on AWS, Claude Models on Google Cloud (Anthropic managed), Bedrock, Vertex or Foundry. Feature availability varies among them, so the platform decides which levers are candidates at all.